Gareth, a cloud engineer at a travel company, routes developers through a Claude apps gateway to Amazon Bedrock. He has turned on the prompt attacks filter of an Amazon Bedrock guardrail and learns that it needs prompts wrapped in input tags. He would prefer the gateway to add them.

Claude Code 2.1.316 added `guardrail.input_tagging` on Claude apps gateway Bedrock upstreams, an upstream being a provider that the gateway sends developers to. The setting wraps prompts in the input tags that the guardrail's prompt attacks filter needs.

Gareth has one more choice to make, about the system prompt. The value `all_messages_and_system` also tags the system prompt, so he picks that value for `guardrail.input_tagging` if he wants the system prompt tagged along with the messages.